**Webhook replay tool (Zoom plugin testing guide)**

A webhook replay tool is a small testing aid recommended in the testing and development guide of the Zoom plugin, a partner-built Claude plugin in Anthropic's knowledge-work-plugins GitHub repository. The tool has two parts. The first saves each incoming Zoom webhook payload, meaning the JSON body of an event notification, to a file. The second reads a saved file back later and passes the payload to the same handler. The guide describes the tool as simple and as something developers build themselves for testing.